**Search box on the Claude for Government Config page**

The Config page's search box was added in Claude for Government release 2026.08.28.1. It finds a setting by its name or by its description and then takes the admin to that setting. The Config page holds settings under areas such as Compliance and telemetry, Product availability, and Integrations, and the search box gives a direct route to one of them.